On Monday an engineer at a bridge-inspection firm had Claude edit a file in a chat, and on Tuesday she only asked questions in that same chat. The developer of the firm's activity scorecard needs to know whether Tuesday counts as hands-on work.

The Claude Enterprise Analytics API got a new session rule for chats in Chat and Cowork unified on November 20, 2026. A session starts the first time on a UTC day that Claude successfully runs a Bash command, creates a file, or edits a file, and it ends when that day ends. Under this rule, Monday has a session and Tuesday has none.

Previously, a chat counted as a session after moving into a Cowork cloud session (a sandbox where Claude runs code), later days included. Uploading some file types could cause that move. The change was set to reach chats gradually.